**`CLAUDE_STREAM_IDLE_TIMEOUT_MS` and the pings-only window**

`CLAUDE_STREAM_IDLE_TIMEOUT_MS` governs how long Claude Code keeps a stream that carries only pings while Claude thinks. Behind a Claude apps gateway whose upstream is not `provider: anthropic`, that window runs about 7.5 minutes longer than the value itself:

| Value | Time on pings alone |
| - | - |
| `300000` (default) | About 12.5 minutes |
| `900000` | About 22.5 minutes |
| `1800000` | About 37.5 minutes |

These times don't apply when `provider: anthropic` is the model's only upstream, where the same values last longer.